**Sanity connector: project, dataset and configuration tools**

The Sanity connector for Claude has eight tools dealing with projects, datasets and configuration, according to the tool list on its Claude marketplace page:

```
create_project
list_projects
get_project_studios
list_organizations
create_dataset
list_datasets
list_embeddings_indices
add_cors_origin
```

Two of them create something (`create_project`, `create_dataset`), four begin with `list_`, one begins with `get_`, and `add_cors_origin` is the only one beginning with `add_`.